An aquarium's exhibit-signage writer is a shell alias that a developer wrote long ago for a personal experiment. It pipes in a key and selects a saved profile. She has now added the aquarium's Google Cloud project and workspace, but calls keep using her old credentials.

The `ant` CLI ranks several credentials above its settings for Claude Models on Google Cloud (Anthropic managed). Any one of these wins if present:

- The variables `ANTHROPIC_API_KEY`, `ANTHROPIC_AUTH_TOKEN` and `ANTHROPIC_PROFILE`.
- The flags `--profile`, `--api-key-stdin` and `--auth-token-stdin`.

She needs to remove those flags from the alias and clear the variables:

```bash
unset ANTHROPIC_API_KEY ANTHROPIC_AUTH_TOKEN ANTHROPIC_PROFILE
ant auth status
```

Anthropic's Workload Identity Federation variables also outrank the settings and must be unset too. With `ant` 1.43.0 or later, the status output should then name `Google Cloud`.